**Recordings saved straight to S3: which Zoom plugin skill applies**

A developer who wants recordings written directly to S3, with no download through Zoom servers, is looking for something other than the Recording Download Pipeline in the partner-built Zoom plugin (GitHub repository anthropics/knowledge-work-plugins). The pipeline downloads Zoom Meeting cloud recordings and copies them onward to your storage. Direct saving is what Video SDK BYOS (Bring Your Own Storage) does, and the skill that the plugin names for it is `zoom-video-sdk`.